**Gating or blocking calls to one of your tools**

An application built with the TypeScript Claude Agent SDK may have a custom tool that Claude should call only with approval, or should not call at all. Both controls are set on the config object returned by `createSdkMcpServer()`, the function that packages custom tools into an in-process MCP server. The setting you add there for the tool in question is `permission_policy`.